**Open-ended and limited instructions**

Open-ended instructions, in Claude Platform's test for promptable versus non-promptable offerings, means that end customers (your own customers) can type their own requests to Claude. This holds even if your product adds a system prompt. Limited instructions means that end customers click a button, pick an option, or supply content, and only you write the instructions. This is the first of two questions in the test, and the second concerns output.